Orders peak at noon for a food-truck preorder app, and the team plans to move its Claude account login tokens from ES256 to RS256 signatures at 11:55. Their library accepts only one algorithm at a time.

The timing carries some risk. With Sign in with Claude, a Beta Service that can change during the beta, switching an app to RS256 in the Claude Console takes effect within 2 minutes. Until it does, any given ID token, the signed token that a sign-in produces, might use ES256 or RS256. The app should accept both during that window if it can. A library limited to one algorithm might reject a sign-in in that time, so some customers could be turned away just before the rush. A quieter hour would expose fewer of this team's logins to that window.